Must a request use Opus or Sonnet to get JSON that matches a schema? No, nine other Claude models qualify. Among Mythos models they are `claude-mythos-preview`, `claude-mythos-5`, `claude-mythos-5-1` and `claude-mythos-5-2`. Fable offers `claude-fable-5`, `claude-fable-5-1` and `claude-fable-5-2`, and Haiku offers `claude-haiku-4-5-20251001` and `claude-haiku-5-5`. All nine take a plain schema in `output_config.format`, which is how structured outputs with a raw JSON schema are requested.